**Q: Claude is already working on my request in Slack and I left out an important detail. Do I tag it again in a new message?**

A new tag isn't needed. In Claude Tag, where Claude takes part in your team's Slack workspace as a member, you add context or change course by replying in the thread where Claude is working. Claude reads every reply posted in that thread, tagged or not. So open the thread, write the missing detail or the new direction as an ordinary reply, and Claude will read it. In a channel, everyone there can see and join the exchange, so a teammate's reply in that thread gets read the same way.